Two projects with 3,000 remote (cloud-run) sessions each total 6,000, which is over the 5,000-session cap for a by-project listing on the Claude Compliance API's `GET /v1/compliance/apps/sessions/remote`. The 400 `invalid_request_error` advises sending fewer projects or listing with no project filter, although the unfiltered list leaves out some sessions. If the request names only one oversized project, the message's second sentence starts with `List without project_ids[]`. The cap belongs to the `project_ids[]` filter.